The mail administrator at a landscaping-quote service offers three candidate passwords: `oak'leaf7`, `maple9\` and `elm\'row`. The developer must store one for self-hosted Claude Managed Agents, which runs on Docker Compose and signs in to the SMTP server to send alerts.

On Docker Compose, the password goes in `.env` as `CMA_MAIL__PASSWORD`, wrapped in single quotes, and a single quote inside it is written as `\'`. Two forms aren't allowed: a backslash at the end, and a backslash right before a single quote. That rules out `maple9\` and `elm\'row`. The first candidate works once its quote is escaped:

```text
CMA_MAIL__PASSWORD='oak\'leaf7'
```

A password with no special characters is still quoted, as in `CMA_MAIL__PASSWORD='your-password'`. The server must be restarted afterward.